**The "Your usage limits" card**

The "Your usage limits" card was added to Settings > Usage in Claude Desktop v4.23118.0 (2026-11-05) for third-party deployments. It displayed the person's session and weekly usage limits. The card applied where the person signs in to a gateway in the app and that gateway reports the limits. Spend limits were not shown on it.